**When would I pick a cloud session over Remote Control in Claude Code?**

Four situations point to a cloud session:

- You have to close or shut down your computer before the task is done.
- You want to run multiple tasks in parallel.
- You want to start a task without any local setup.
- The task is on a repo you haven't cloned.

These follow from where each option runs. A cloud session works in a cloud VM from a fresh clone of your repository and continues after your laptop closes. Remote Control keeps Claude on your machine, which has to stay on. Before choosing the cloud, confirm the task needs nothing that lives only on your computer.